**Design note: data and presentation are separate in the email-agent demo**

The UI State and Components System of the email-agent demo (anthropics/claude-agent-sdk-demos) keeps state management apart from rendering. Actions and listeners change the data, and components show it. The TypeScript code on each side reflects that split.

**The writing side.** An action handler reaches state through `context.uiState`. It fetches the current value, uses a default when no state is returned, changes the value and writes it back:

```typescript
let state = await context.uiState.get<MyState>(stateId);
if (!state) {
  state = { items: [], count: 0 };
}
state.count++;
await context.uiState.set(stateId, state);
```

This fragment contains no markup. It only moves data in and out of storage.

**The storage side.** UI state persists in SQLite, and the backend's DatabaseManager provides that storage. Above it, the UIStateManager carries out database operations and also handles template discovery and hot reload. A second backend part, the ComponentManager, looks after component instances.

**The drawing side.** A custom React component is a file in `client/components/custom/`, for example `MyComponent.tsx`. It takes the type `ComponentProps` from `'./ComponentRegistry'` and is handed two props, `state` with the current data and `onAction` for triggering an action:

```typescript
import React from 'react';
import type { ComponentProps } from './ComponentRegistry';

export const MyComponent: React.FC<ComponentProps<MyState>> = ({ state, onAction }) => {
  return <div>Count: {state.count}</div>;
};
```

This component contains no storage call. It renders values such as `state.count` and `state.items` from the props that it receives. In both fragments, `MyState` is an interface with an `items` array of `{ id: string; name: string }` objects and a numeric `count`.